**Two settings seem to stop deletes from reaching a memory store on a self-hosted Claude Managed Agents worker: `"disabled"` and `"log_only"`. Which do I pick?**

It depends on whether you plan to turn deletes on later. Both are values of the `EnvironmentWorker` delete-propagation option (`memory_sync_deletions` in Python, `memorySyncDeletions` in TypeScript, `MemorySyncDeletions` in Go), and neither removes anything from the store.

- `"disabled"` never deletes from the store. Pick it when sandbox removals should simply stay local.
- `"log_only"` performs the same checks as the default `"enabled"` mode, then logs what it would have deleted. Pick it to audit the behavior before you trust `"enabled"`.

In TypeScript, an auditing worker looks like this:

```typescript
new EnvironmentWorker({ client, environmentId, environmentKey, workdir: "/workspace", memorySyncDeletions: "log_only" })
```